Priya maintains a logistics backend and has to move a dozen files onto a new data-access layer. Her quick requests to Claude Code always went smoothly: she asked, it worked, she checked the result. This job has eaten an afternoon, and each correction she types drags it out further.

Long tasks in Claude Code, such as refactoring across a dozen files or building a new feature over several hours, come down to two habits. The first is scoping the work before Claude starts. Priya does this with plan mode, where Claude researches without editing source files and hands back a plan for review. The second is steering Claude while it runs. For that she can add instructions to `/compact` so the conversation summary keeps what matters, and she can use rewind to return to an earlier checkpoint when Claude drifts.